A public token URL can replace a tunnel hostname on a Claude Enterprise MCP tunnel connector, on two conditions: Claude can reach it over `https://`, and its scheme, host and port all match those of the sign-in URL in **Authorization endpoint**. A public URL on a different host or port isn't accepted; the only other allowed location is under `tunnel.anthropic.com`. The limit exists because Claude delivers client credentials and the token exchange there. It governs the token and registration fields of **Tunnel OAuth configuration**.